**I'm new to OIDC. How do I work out which values belong in `login_scopes` on a self-hosted Claude Managed Agents server?**

Work backward from the audience. An issuer entry, the block under `auth.issuers` in the settings file that describes your identity provider, has an `audiences` list. That list holds the values that a token's `aud` claim can carry, such as the identifier you registered for the server. `login_scopes` names whichever scopes your provider needs before it issues a token whose `aud` appears in that list.

In an example entry, the two fields look like this:

```yaml
audiences: [api://cma-server]
login_scopes: [openid, cma-server.access]
```

The right scopes depend on what your provider requires. Restart the servers after adding the field.